Dropping a premium tier for one client sounds like one switch, and that is what the developer of a restaurant-inventory app goes looking for. The app resells Claude features to restaurant groups, and one group is leaving the tier that came with extra safeguards.

On Claude Platform, that tier is Enterprise Frontier Safeguards (EFS), and ending it for a customer takes two actions in order. The platform first moves the customer's traffic off EFS. It then removes the eligibility mark from the customer's user profile, shown as **EFS eligible** in the Claude Console.

One exception changes the second action. If the platform will serve the restaurant group with zero data retention (ZDR), the mark stays and only the traffic moves. Deleting the user profile is another way the mark disappears, since deletion removes it too.